Zero-touch setup for end users means a Model Context Protocol (MCP) connector in Claude is already connected the first time they log in. It works because an admin has authorized the connector a single time for the whole organization through its identity provider (IdP), and access passes to users by way of their existing IdP groups. Anthropic calls this Claude feature enterprise-managed auth.